**Q: I'm new to running several Claude Code sessions at once. Is there a simple way to point one of them at another?**

Yes. Claude Code 2.1.232 added session mentions: type `@` in the prompt and mention the other Claude session by its name. Claude then uses the `SendMessage` tool to reach that session directly.

The same version removed a confirmation step from `SendMessage`. When it is given a bare name that exactly matches one live session, it delivers the message. Before 2.1.232 it asked to confirm with a ref first. The shortcut depends on the name being an exact match for a single session that is live.